A growth marketer launching a new product asks two practical questions before connecting Reply.io to Claude. Can he sign off on many pending messages at once as well as singly, and can he tie his reference material and sales pitch to a particular campaign?

The tool list of Reply.io MCP for Claude, the plugin that links a Reply.io account to Claude, speaks to both. For approving messages it includes a single and a bulk tool:

```
reply_approve_message
reply_bulk_approve_messages
```

For knowledge bases, offers and playbooks it includes four more:

```
reply_add_knowledge_base_source
reply_attach_knowledge_base_to_sequence
reply_attach_offer_to_sequence
reply_attach_playbook_to_sequence
```

The first of the four is named for adding a source to a knowledge base, and the other three for attaching a knowledge base, an offer or a playbook to a sequence. The plugin's listing groups draft approval, playbooks, offers and knowledge bases under its work with Jason AI SDR.